A Content Security Policy error that names `frame-ancestors` has two possible causes when a website embedded in an MCP App fails to load in Claude. One is that the site's header leaves out the sandbox host or `https://claude.ai`. The other is that the view has no fixed sandbox host. The sandbox host is the host under `claudemcpcontent.com` from which a connector's views load. Without `ui.domain`, every conversation gets a different host. With `ui.domain` set, conversations can share one host, though a developer shouldn't depend on that in every conversation.